**Q: Our repo already has an `AGENTS.md` for other coding agents. Do I have to create a CLAUDE.md and copy everything over before trying Claude Code?**

No. Claude Code can read `AGENTS.md` as your project instructions, so a repository prepared for other coding agents works without adding a `CLAUDE.md`, an import, or a setting. By default this applies when there is no `CLAUDE.md` or `CLAUDE.local.md` in your working directory or above it. Two caveats matter. Reading `AGENTS.md` directly requires Claude Code v2.1.277 or later. Also, in some sessions Claude can't read `AGENTS.md`; for those, import it from a `CLAUDE.md` instead, which brings its content in through the import.